**Q: So I'm new to this and tried the prompt generator in the Anthropic Console. The template came back with sample inputs and answers I never wrote. Where did those come from, and am I allowed to change them?**

Claude wrote them. As Anthropic explained when it announced the prompt generator on May 20, 2024, Claude in some cases writes example inputs and outputs into the template to give itself clear direction about the types of answers it thinks you want. This happens only some of the time, so other templates may arrive without examples. You can edit the examples so that they match the output formatting you want.